**A well-formed answer that came too early**

A pipeline receives JSON from the Claude Messages API and passes it downstream, yet one async tool call hasn't returned. This can happen because the end of Claude's turn doesn't mean that all calls have ended. The pipeline can guard itself by checking whether any of its calls are still running, or by reading a completion field that it defined in the schema. Either safeguard suits applications that pair async tools with structured outputs.